With the bar exam approaching, a student finishes setting up his study assistant and has no interest in a tour or a schedule. He wants practice questions now. The cold-start-interview skill of the law-student plugin, in Anthropic's claude-for-legal repository, treats him as being in bar prep mode if his role is "Law student studying for bar" or if he said he is prepping for a bar exam. In that mode Claude is told to jump straight into questions, because that is what bar prep users want. The opening line is: "What's the MBE subject you're most worried about? Let's drill that." If his learning style is drill-me, where Claude asks and pushes back without giving the answer, Claude names the subject, poses a first question on it and adds, "Don't look it up."